**Reads of our Claude IP allowlist succeed, but every write gets `ip_allowlist_changes_disabled`. Is it a scope problem?**

A different key won't help. That 403 means Anthropic sets your organization's list, so the IP allowlist Admin API (beta) lets you read it but not replace it. Contact Anthropic support.

Three other errors also point at the organization or the environment:

- **403 or 404:** a cloud platform manages the organization, and these endpoints aren't available there.
- **400 `organization_type_not_supported`:** the endpoints don't serve this type, such as an organization no longer on Claude Enterprise. Use a credential from a Claude Console or Claude Enterprise organization.
- **403 `sandbox_egress_restricted`:** the request came from a Claude sandbox with restricted network access. Send it from outside the sandbox.